**I sync the MCP Registry with `updated_since`, and I start each window exactly where the last one ended so I never see the same record twice. That's the cleanest approach, isn't it?**

It risks losing updates. For an aggregator, a service that keeps its own copy of MCP Registry data, the recommended approach is to let consecutive sync windows overlap a little. In practice, the `updated_since` value you send to `GET /v0.1/servers` reaches slightly back into the period that the previous sync covered.

The overlap means some records can arrive twice, so deduplicate them using the server name and version together. With both measures in place, retries and timestamp boundaries do not lose updates. The MCP Registry is in preview, and breaking changes or data resets may occur before general availability.